Running all workflow agents on a single model, without touching the models of other subagents, is possible from Claude Code 2.1.296 through `CLAUDE_CODE_WORKFLOW_SUBAGENT_MODEL`. That version also addressed the case where a subagent should auto-compact sooner than the main conversation's window would have it. The setting for this is `autoCompactWindow`, which can be written in the subagent's frontmatter or in a definition passed with `--agents`.